**Q: I'll link my sandbox Console org to my Max plan for now and switch to the production org later in settings. Could I also link my colleague's Ultra plan to the same org to stack credits?**

Both ideas run into limits. The link for subscriber Claude API credits is one to one: a Max, Ultra, or Team plan connects to a single Claude Console organization, and an organization can receive credits from just one plan. Your colleague's Ultra credits can't join your Max credits in the same organization.

Switching isn't self-service either. Once linked, the organization can only be changed by contacting support. Choose the organization where you intend to build from the start, which in your case may be the production one.